A Ruby consultant submits code to the Anthropic SDK for Ruby that uses pattern matching to handle each kind of event the API sends. Every kind she knows has its own branch, and her tests pass. A reviewer still marks it Important, and she asks why.

The reason is in the repository's own rules in `REVIEW.md` of anthropics/anthropic-sdk-ruby. A Ruby `case … in` on an event, content block or other API value is reported as Important when it has no `else` or catch-all arm that lets the value through. The stated cause is that an unmatched value raises `NoMatchingPatternError`. An event that matches none of her branches would therefore raise that error. She fixes the code by adding an `else` or catch-all arm that lets the unmatched value through.